A travel-itinerary service is moving one of its streamed Claude calls from `$client->messages` to `$client->beta->messages`. The developer has copied the code that collects events into a finished response and wonders whether it can stay unchanged.

One line has to differ. In the Claude PHP SDK, `MessageAccumulator` builds the complete message from a stream, and it offers two factory methods that match the two places a stream can come from. `forMessages()` serves streams from `$client->messages`, and `forBetaMessages()` serves streams from `$client->beta->messages`.

```php
use Anthropic\Lib\Streaming\MessageAccumulator;

// Stream from $client->messages
$accumulator = MessageAccumulator::forMessages();

// Stream from $client->beta->messages
$accumulator = MessageAccumulator::forBetaMessages();
```

The itinerary call that moved to the beta client needs the second form. The service's remaining calls on `$client->messages` keep `forMessages()`.